Storage byte counts never appear on a Claude for M365 metric. If a chat can't be saved because the browser has no room, Anthropic receives only a broad range for the amount the add-in has stored there. If the browser fails to copy a conversation into storage, Anthropic receives the device's RAM, rounded by the browser, plus the memory limit for the add-in's scripts as a 1 GB band. These values are labels on the add-in's metrics for those two failures.